**Hi! Hobby project here. I wanted one config value read from an env var, and Claude Opus 4.5 built me a layered settings system across new files. How do I rein it in?**

You've met a known tendency. Claude Opus 4.5 and Claude Opus 4.6 can overengineer by creating extra files, adding unnecessary abstractions, or building in flexibility nobody requested. The remedy is specific guidance in your prompt that keeps solutions minimal. Two excerpts from Anthropic's sample prompt carry the main idea:

```text
Avoid over-engineering. Only make changes that are directly requested or clearly
necessary.

The right amount of complexity is the minimum needed for the current task.
```

Reading one environment variable is what you directly requested, and a layered settings system goes past the minimum for that task. The full sample adds rules on scope, documentation, defensive coding, and abstractions.